An airline crew-scheduling assistant on Claude Opus 5.6 declares a `swap_shift` tool that few conversations use. Its developer fixes a typo in the tool's description, and only the chats where Claude had already been offered the tool start returning 400 errors.

The tool was declared with `defer_loading: true`, and that setting explains the split. A deferred tool is absent from Claude's context until a message or a tool search result refers to it, and until then the prefix check ignores it. That check applies on models with preserved thinking, where changing the system prompt, tools or an earlier message can invalidate later thinking.

Before the first reference, the developer can add, edit or delete `swap_shift` freely. After it, any of those edits is a change. Running conversations that have referred to the tool should keep receiving the `tools` of their last successful request.